# Design and Slides in Claude Desktop for Claude for Government

Design and Slides is the feature of Claude Desktop in Claude for Government that produces visual work on request. A member asks Claude for a design, such as a mockup, a poster, or a web page, or for a slide deck. The result opens beside the conversation, and the member and Claude can both edit it.

The feature is in beta and has two prerequisites. Design and Slides are off until the organization's administrators turn them on, and the app must be Claude Desktop 6.6395.0 or later.

One starting point is the **Artifacts** page, which opens from **Artifacts** in the sidebar. Under the heading **Make something new** are a **Design** card and a **Slides** card. Clicking either one opens a blank design or deck next to a message box, where the member tells Claude what to make. A card appears only for a type that administrators turned on, so an organization that enabled only Slides shows the **Slides** card and not the **Design** card.

Members who want the work to follow their brand can add a design system on their computer. The design system gives Claude the brand's colors and type to use.

The input device determines how much a member can do directly. Editing a design or deck by hand requires a mouse or another pointing device, and so does exporting one. A member who works with the keyboard alone can still ask Claude to create a design or deck and to change it.